Data that your application hands to an external tool or service leaves the scope of Anthropic's HIPAA coverage for the Claude API while that service processes it. Flagged content and legal holds are outside the scope too. A feature in beta is generally uncovered by the Business Associate Agreement (BAA), and only an explicit listing as eligible in the feature eligibility table changes that. These are limits of HIPAA readiness, the arrangement for handling protected health information (PHI).